The Ralph Loop plugin's Stop hook, the bash script that keeps a loop running inside a Claude Code session, can fail on Windows when `bash` resolves to WSL bash instead of Git Bash. The plugin's README lists two examples of the errors that appear in this case:

```
wsl: Unknown key 'automount.crossDistro'
execvpe(/bin/bash) failed: No such file or directory
```

These messages are given as examples of the failure.